**Q: Okay, chatty question: if I'm happy with the spreadsheet CRM that crm-autopilot keeps for me, is Claude going to keep nudging me toward HubSpot? When does that come up?**

The crm-autopilot skill in Anthropic's Small Business plugin tells Claude to suggest moving from the lightweight CRM to a real CRM such as HubSpot only when the data says so. It lists three signals: more than about 150 open deals, more than one person needing to edit at the same time, or the owner asking for reporting the sheet cannot do. Even then, Claude is to say it once and not repeat it. The skill reasons that an owner who decided against a CRM usually had a reason, and that nagging turns a useful skill into an annoying one.